Once a Client ID Metadata Document (the JSON at the client's URL-formatted `client_id`) passes validation, SEP-991, the Model Context Protocol (MCP) proposal created 2025-07-07, continues the flow with a consent page that displays the `client_name`. When the user approves, the authorization server sends an authorization code via the `redirect_uri`. The client exchanges the code for an access token, again identifying itself with the same URL:

```
client_id=https://app.example.com/oauth/metadata.json
```

It then sends MCP requests to the MCP server with that token.